**`Files.ReadWrite.All` and `Sites.ReadWrite.All` (Claude for Government)**

`Files.ReadWrite.All` lets Claude, through the Microsoft 365 connector in Claude Desktop, create, replace, rename, move, copy and delete files and folders that the member can edit in OneDrive and SharePoint. It also covers creating sharing links for people in the agency's Microsoft tenant and publishing pages on SharePoint sites. `Sites.ReadWrite.All` lets Claude add, edit and delete items in SharePoint lists. Sharing links, page publishing and list editing additionally need the matching **Optional tools** choice on the **Microsoft 365** card, which is off by default and needs Claude Desktop 19.9903.0 or later.